Direct data access for Claude is enabled by configuring MCP servers, the connections to a team's data tools, in `.mcp.json` or in Claude Code settings. Suggested targets include ingestion tools (Fivetran, Airbyte, Stitch), orchestration tools (Airflow, dbt, Dagster, Prefect), spreadsheets (Google Sheets, Excel), notebooks such as Jupyter or Hex, analytics/BI tools such as Amplitude, Looker or Tableau, and data warehouses (Snowflake, Databricks, BigQuery, Definite or any SQL-compatible database). The suggestions come from the README of Anthropic's Data Analyst plugin in anthropics/knowledge-work-plugins, which says the plugin works best when connected to data infrastructure.